**Params left out of the compaction request (Go tool runner)**

The compaction request is the summary request that the Anthropic Go SDK's tool runner sends after `CompactBeforeNextTurn()` (beta `compact-2026-09-04`). It omits several of the runner's params:

- `ContextManagement`
- `StopSequences`
- a `ToolChoice` that forces tool use (`any` or `tool`)
- the output format: `OutputConfig.Format` or `OutputFormat`, and the `OutputConfig.Format` of each entry in `Fallbacks`

The API doesn't accept these together with `Compaction`. The runner sends them again on the requests that follow. A `ContextManagement` that holds a `compact_20260112` edit is a different case, because it blocks the compaction with an error.